**Managing one VOD channel in the Zoom Events API**

Inspecting, editing or removing an existing Video On-Demand (VOD) channel in the Zoom Events API goes through one path under the base URL `https://api.zoom.us/v2`, made from the hub's ID and the channel's ID:

```
/zoom_events/hubs/{hubId}/vod_channels/{channelId}
```

PATCH applies an update, DELETE removes the channel and GET returns its details. The Zoom plugin, found in Anthropic's knowledge-work-plugins repository, records the update as `UpdateVideoChannel` (spelled with "Video" instead of "VOD"), the deletion as `DeleteVODChannel` and the read as `getVODChannelDetail`.